**The `TOOLS` list that enables programmatic tool calling for web research**

`TOOLS` in the June 25, 2026 Claude Cookbook harness (Python, Messages API) turns on programmatic tool calling, where Claude invokes web tools from sandboxed code. Code execution is the only tool Claude can call directly. Search and fetch name it in `allowed_callers`, and their results are excluded from the response.

```python
TOOLS = [
    {"type": "code_execution_20260521", "name": "code_execution"},
    {
        "type": "web_search_20260318",
        "name": "web_search",
        "max_uses": 10_000,
        "allowed_callers": ["code_execution_20260521"],
        "response_inclusion": "excluded",
    },
    {
        "type": "web_fetch_20260318",
        "name": "web_fetch",
        "max_uses": 10_000,
        "max_content_tokens": 1_000_000,
        "allowed_callers": ["code_execution_20260521"],
        "response_inclusion": "excluded",
    },
]
```